A record of a deleted custom role in the Claude Compliance API feed (`GET /v1/compliance/activities`) identifies the role by tagged ID only, through `role_id`, and does not give its name. The record made when an admin creates a role-based access control (RBAC) custom role has both pieces, `role_id` and `role_name`. Code that expects a name should therefore look for it on `rbac_role_created` activities and not on `rbac_role_deleted` activities, which mark an admin's deletion of the role.